Global, multi-region and regional endpoints are all supported when Claude Code runs on Google Cloud's Agent Platform, the service formerly named Vertex AI. A single region is written like `us-east5`, a multi-region location like `us` or `eu`, and the global endpoint as `global`. Not every Claude model is offered in every location. Whichever form is chosen, the value goes into one environment variable, `CLOUD_ML_REGION`:

```bash
export CLOUD_ML_REGION=global
```